Stock performance is the one dataset in the Equity Research Tear Sheet workflow that skips an intermediate file; it goes straight into the document. For everything else, the S&P Global tear-sheet skill instructs Claude to save results as soon as each query returns. The profile goes to `company-profile.txt`, raw financial values to `financials.csv`, multiples to `valuation.csv`, estimates to `consensus.csv`, earnings call takeaways to `earnings.txt` and peer data to `peer-comps.csv`. Segment revenue goes to `segments.csv` unless none came back, in which case that file is skipped. All of these files live under `/tmp/tear-sheet/`.